Removing a Claude Science plugin in Claude includes a choice about its connectors, the links that let Claude use outside services. You decide which of the plugin's connectors are removed along with it. Any connector that you keep remains available, and Claude can still use it after the plugin is gone.